When a customer connects a new photo storage account, a real estate listing agent runs Python code to save the login details through the Claude API. The request comes back with status 403, and the message starts with `Requests sent from a sandbox with restricted network access are not allowed to set`.

The code sits in a `limited` cloud sandbox on Claude Managed Agents (beta, header `managed-agents-2026-04-01`), and the request concerns a vault credential. This message marks vault credential requests that fail because of what they set in `auth`, a field spelled `Auth` in C# and Go. It is distinct from the 403 about another organization owning the key.

The developer should move the vault credential request out of the sandbox. The refusal comes from the Claude API, so `allowed_hosts` entries do not fix it, and `unrestricted` networking should stay off even if the message suggests it.